# Handover memo: the cache test in our Python chat service

You are inheriting a Python service that calls the Claude API with prompt caching, meaning that a byte-identical prompt prefix is served from cache at a reduced price. One test in the suite looks redundant, and I want to explain why it stays.

```python
def test_second_request_reads_cache():
    request = build_request()      # our prompt-assembly code
    send(request)                  # our wrapper around the SDK call
    response = send(request)
    assert response.usage.cache_read_input_tokens > 0
```

A broken cache announces nothing. Calls succeed, no error appears, and the only effect is higher spend. The usual story is that caching worked on day one and a later edit to prompt assembly made every request miss, sometimes for months. A recurring assertion like this one, or monitoring on the `usage` fields, protects better than someone looking once by hand.

The asserted field counts tokens served from cache on that request. Their discounted price varies by model, so do not hardcode a single rate. In real conversations the value should cover the entire earlier prefix and climb with each turn. If you port the test, the TypeScript, Ruby and Rust SDKs use the same path, `response.usage.cache_read_input_tokens`.

When reads sit at zero across repeated requests whose prefixes should match, a silent invalidator is at work. More staring at `usage` will not find it: reads can only occur at positions where a previous request wrote a `cache_control` breakpoint, so the numbers show that the prefix broke without showing where. Diff the rendered prompt bytes of two requests. Cache diagnostics, on platforms that have it, can also localize the point.